Matching against Anthropic's list comes last when a platform works out whether a customer can get Enterprise Frontier Safeguards (EFS). Ahead of it come the platform's own criteria, where Anthropic has approved such criteria in writing. Ahead of both is the direct agreement between platform and customer: anyone lacking one is handled as a customer without EFS. Together these three parts form the EFS eligibility check.